# Troubleshooting: what disappeared when an identity provider connection was deleted?

**Symptom.** An identity provider connection is gone from the parent organization, and you need to know which single sign-on routes and group mappings went with it.

**Where to look.** Query the Compliance API activity feed for the deletion activity:

```
GET /v1/compliance/activities?activity_types[]=org_idp_connection_deleted
```

Keep paging until `has_more` is `false`, since a page can hold fewer than `limit` activities while more remain. Find the connection by `idp_connection_id`, or by `display_name`, which holds the name it carried when it was deleted. Deleting a connection also removes the settings that referenced it, and the activity itemizes them.

**What to check.**

1. *Domains.* The optional `unrouted_domains` array lists verified domains that sent single sign-on through this connection. None of them routes anywhere now.
2. *Directory sync.* If `directory_removed` is `true`, a directory sync connection was removed in the same deletion.
3. *Roles.* The optional `role_mappings_removed` array holds the group-to-role mappings that were lost. Every entry gives the identity provider group it matched (`idp_group_name`), the role that the group's members received (`role`) and the organization that owned the mapping (`organization_uuid`). Events recorded before `organization_uuid` existed do not set it.
4. *Seat tiers.* The optional `seat_tier_mappings_removed` array does the same for group-to-seat-tier mappings. Its entries contain `idp_group_name`, `seat_tier` (the seat tier the group's members were given), `organization_uuid` and `organization_id`.

All three arrays are optional, so allow for an activity that omits them. The `actor` field is present on the activity, and the optional `created_at` accompanies it.